Helix GenoSphere, the Claude plugin for querying the Helix GenoSphere™ research dataset, is characterized in its Claude marketplace listing as "A read-only window into population-scale genomics, no SQL required." Read-only means that users retrieve information through the plugin without changing the data. SQL is a language for querying databases, and the listing says users of the plugin do not need it.